**Getting access to the Claude API**

The Claude API is what organizations use when they want to build with Claude. An organization that intends to do this starts by creating a Claude Console account. One condition comes attached: access to the API is subject to Anthropic's Commercial Terms of Service.

The account opens the Claude Console, which brings four activities together in one place. An organization creates its API keys there. It adds users to its team there. It sets up billing there. It can also experiment with Claude there, using the Workbench. The first three activities concern how the organization manages its use of the API, while the fourth concerns trying Claude itself. The Workbench is a part of the Console, and experimenting with Claude is its purpose.

A separate route exists for one particular group. Alignment researchers who are interested in the API for AI alignment research purposes can look into the External Researcher Access Program. That route is described by two things together: the person is an alignment researcher, and the purpose of the access is AI alignment research.

**Review questions**

1. What does an organization create in order to build with the Claude API? A Claude Console account.
2. Which terms govern API access? The Commercial Terms of Service.
3. Which part of the Console is meant for experimenting with Claude? The Workbench.